A Zoom bot under development should fail fast: 2 join tries 10 seconds apart, then 1 reconnect try with a 1-second base delay. A cost-sensitive batch bot is conservative, with 3 joins 2 minutes apart and 2 reconnects from a 5-second delay. A high-priority production bot retries aggressively, with 10 joins 30 seconds apart and 5 reconnects from a 1-second delay. These example profiles come from the Linux Meeting SDK bot guide in the partner-built Zoom plugin, which sets them through environment variables, as in the batch case:

```bash
export BOT_JOIN_RETRY_ATTEMPTS=3
export BOT_JOIN_RETRY_INTERVAL_MS=120000  # 2min
export BOT_RECONNECT_MAX_ATTEMPTS=2
export BOT_RECONNECT_BASE_DELAY_MS=5000   # 5s
```